**My Agent Skill isn't tied to a file type. It helps with git commits. What can the "when to use" part refer to?**

It can refer to what the user asks for. The example description for a Git Commit Helper Skill does exactly that:

```yaml
description: Generate descriptive commit messages by analyzing git diffs. Use when the user asks for help writing commit messages or reviewing staged changes.
```

A trigger can also be something the user mentions. The example PDF Processing Skill closes its description with `Use when working with PDF files or when the user mentions PDFs, forms, or document extraction.` That clause combines a working context with words that might come up in a request. Both kinds of trigger help Claude determine when to select the Skill.